Claude Opus 4.8, Claude Sonnet 5, Sonnet 4.6, Sonnet 4.5, Opus 4.1, Opus 4 and Sonnet 4 cache a prompt prefix only once it reaches 1024 tokens. Opus 4.7, Mythos Preview and Haiku 3.5 require twice as much, 2048 tokens. These numbers are the minimum cacheable prefix of Claude prompt caching. A request whose prefix is shorter than its model's number still succeeds, but the `cache_control` marker on it creates no cache entry.